**How do I stop Claude from dropping optional values in structured outputs?**

*We extract contact records with Claude Fable 5.2 and lose optional fields. How should I reshape the schema?*

Make every property required, and permit `null` wherever the input might have no value:

```json
{
  "type": "object",
  "properties": {
    "name": { "type": "string" },
    "notes": { "type": ["string", "null"] }
  },
  "required": ["name", "notes"],
  "additionalProperties": false
}
```

The advice applies to Claude Mythos Preview and models numbered 5.5 or lower, which can skip an optional property and can't revisit it after writing a later one. There is a cost: each property that allows `null` uses up one of the 16 union-type parameters permitted per request across all strict schemas. Where you prefer to keep properties optional, place them after the required ones.